**A gcloud token as the Bearer credential**

Running `gcloud auth application-default print-access-token` through shell substitution puts an access token into the `Authorization` header, in the position where the direct Claude API example has `$ANTHROPIC_API_KEY`. Version and beta headers accompany it:

```bash
-H 'anthropic-version: 2026-10-21' \
-H 'anthropic-beta: managed-agents-2026-04-01' \
-H "Authorization: Bearer $(gcloud auth application-default print-access-token)"
```

These are the three headers in the Google Cloud (Anthropic managed) example for Get Session Resource, the beta endpoint that retrieves one resource of a Managed Agents session.